A quality assurance lead at a media company hears that leadership plans to track how much faster teams ship after changing their process around Claude Code. She worries that the dashboard will show only speed, leaving nobody able to say whether the software got better or worse.

Anthropic's on-demand webinar "From Claude Code to an AI-native SDLC", where SDLC stands for software development lifecycle, includes a lesson on this measurement problem. It teaches how to take a baseline, a set of starting measurements, that pairs every speed measure with a quality measure. Under that rule, no speed number is recorded alone: each one has a quality number beside it. The lesson is part of a session in which Anthropic's Applied AI team shares the path it follows with enterprise engineering organizations.